# Code review: Google Workspace settings for a Claude apps gateway

A teammate proposes these `gateway.yaml` values, written here as key paths, so that Claude Code users can sign in to the team's Claude apps gateway with Google Workspace. The change description says that access will be limited with group-based `allowed_groups` and that sessions should renew without a new login.

```text
oidc.issuer: https://accounts.google.com
oidc.scopes: [openid, profile, email, offline_access, groups]
```

**Issuer: approved.** `https://accounts.google.com` is the correct value for Google Workspace.

**Scopes: change requested.** This list is the one meant for an Okta org authorization server. A refresh token is what allows the gateway to renew a session silently, and the gateway normally asks for one through the `offline_access` scope. Google pays no attention to that scope. Trim the list and request offline access through extra authorization parameters:

```text
oidc.issuer: https://accounts.google.com
oidc.scopes: [openid, profile, email]
oidc.extra_auth_params: { access_type: offline, prompt: consent }
```

**Groups: change requested.** The id_token that Google returns has no groups in it, so group-based `allowed_groups` or `managed.policies` rules depend on `oidc.google_groups` being configured. Please add it. If the team would rather skip it, rewrite the rules around email domains: `oidc.allowed_email_domains` decides who is a member, and `managed.policies.match.email_domain` decides which policy applies.

**Question from the author:** "With silent renewal, what happens when someone leaves?" Once the identity provider disables the account and refuses the next refresh, that developer's session ends within `ttl_hours`.